To give one Claude Enterprise member a higher monthly cap, express the new value as a decimal string in minor units. With cents as the unit, `"500000"` stands for 5,000 dollars. Identify the member through a scope of type `"user"` with their `user_id`, and choose `"monthly"` as the period. The Spend Limits API stores this as a per-user override and returns its `id` and `amount`. In the Python SDK the call is `spend_limits.set`:

```python
client = anthropic.Anthropic()

override = client.beta.organization.spend_limits.set(
    scope={"type": "user", "user_id": "user_01AbCdEfGh"},
    amount="500000",
    period="monthly",
)

print(override.id, override.amount)
```